**Requesting Claude Code Review on a fork pull request**

Claude Code Review reviews a GitHub pull request from a fork only on request, through a comment command such as `@claude review`. The commenter needs write access to the base repository. The usual conditions for comment commands also hold: the command goes in a new top-level pull request comment (not an inline comment, a review body, or an edit of an earlier comment), the whole command sits on one line at the start, and the pull request is open.